**Timeline: The life of a retail AI pilot**

Anthropic's Enterprise AI Transformation Guide for Retail attaches particular activities to each stage of a pilot.

**At design.** The pilot should be shaped to reveal possibilities beyond its immediate scope. In one of the guide's examples, a marketing team that sees merchandising succeed with demand forecasting starts imagining campaign performance prediction and trend analysis.

**Before launch.** Stakeholders need concrete success metrics that they understand and accept. These typically fall under adoption, efficiency, quality, customer impact, revenue and margin impact, and satisfaction. Examples include daily active users, inquiries handled per hour, cart abandonment, average order value and Net Promoter Scores (NPS).

**Every week.** Teams track the metrics so that problems surface early.

**Every month.** Teams review the metrics for trends and adjust their approach according to data, not assumptions. The guide also suggests a monthly "AI Showcase," a structured cross-functional session in which pilot teams highlight their projects. It should feature live demonstrations, before-and-after comparisons of productivity or conversion metrics, and open discussion of brand consistency, customer privacy and quality control.

**After the pilot concludes.** A post-mortem examines what unfolded and why. It covers the quantitative results together with qualitative insights: unexpected benefits, friction points and workarounds. On the technical side, it probes system reliability, integration challenges, data quality surprises and infrastructure needs. It also asks why some teams embraced the technology while others quietly resisted. The guide says these learnings should be documented systematically, because they become the foundation for scaling successful pilots.